**Identifying a Skill version in the C# SDK's beta service**

A Unix timestamp once identified a Skill version in the beta Skills service of the Anthropic C# SDK, through a `Version` property. Release 12.44.0 of 2026-08-27 deleted that property, and versions were addressed from then on by an identifier starting with `skver_`, found in the `ID` of `BetaSkillVersion`. Code that used `DisplayTitle` or `LatestVersion` also needed edits, since the current names are:

```text
BetaSkill.DisplayName
BetaSkill.LatestVersionID
SkillCreateParams.DisplayName
```